Before approving a new data provider, the head of research at an asset manager asks a plain question: what does this company say it is, what does it cover, and how quickly does the material arrive? For Quartr, a plugin in the Claude marketplace, the listing answers in the company's own words. Quartr calls itself "the first-party data layer for institutional finance." On coverage, it claims "Everything said and published by public companies," which takes in spoken material such as earnings calls and published material such as filings and reports. On form and timing, Quartr says the data is "structured for AI and delivered in real time." These statements are Quartr's description of itself in its Claude marketplace listing, and the head of research records them as the vendor's claims.